**`multiagent` on Amazon Bedrock supports only `coordinator`**

`multiagent` is the optional orchestration configuration in the beta Create Agent endpoint (`POST /anthropic/v1/agents`) for Claude Managed Agents. Amazon Bedrock supports one type for it, `coordinator`, and a request with any other type fails with a 400 error. Under this topology, the session's primary thread orchestrates the work by spawning session threads. Each spawned thread runs an agent drawn from the `agents` roster.

```json
{
  "multiagent": {
    "type": "coordinator",
    "agents": ["<agent ID>"]
  }
}
```